Two features on, one off: that is what a newly created Claude Managed Agents (beta) agent gets when its `multiagent` block leaves the members unstated. Take a developer who specifies only a roster of delegates:

```text
{"type": "multiagent_20261001", "subagents": {"type": "enabled", "predefined_agents": [...]}}
```

This agent can also start dynamic workflow runs and has no advisor model, since `workflows` falls back to enabled and `advisor` to disabled. An omitted `subagents` would be enabled as well. These are the create-time defaults of the `multiagent_20261001` type, which Amazon Bedrock does not take.